"Which of these two pale colors is for the words?" asks a nightclub manager who is building a deck for prospective sponsors. His slides have a dark purple look, and he has been switching his text between a light violet and a near-white shade.

The deck uses the Midnight Galaxy theme from the theme-factory skill, part of Anthropic's anthropics/skills repository on GitHub. The theme gives the two colors separate jobs. Silver, `#e6e6fa`, is for light highlights and text. Lavender, `#a490c2`, is the soft accent color.

Following those roles, he sets his text and highlights in `#e6e6fa` and keeps `#a490c2` for accents. Both work alongside the theme's Deep Purple base, `#2b1e3e`, and its Cosmic Blue mid-tone, `#4a4e8f`.